Hana is automating inventory questions for a bookstore. She passed a schema for her stock-check function to Claude through the Claude API and expected the answer to come back with the number of copies. Instead, the response named her function and listed inputs, and no count appeared.

That is how tool use in the Claude API works. Claude's reply includes a tool use block, which is an instruction to her code naming the function and the input parameters. Her own program does the running. Hana's code has to extract the tool information from that block, execute the actual stock-check function, and send the tool result back to Claude along with the complete conversation history. Claude's final response comes after that, with the result available to it.